A `disallowedTools` entry with a specifier still removes the whole tool from a Claude Code subagent. This line takes away all of Bash, not just pushes:

```yaml
disallowedTools: Bash(git push *)
```

To keep Bash and deny specific commands, add a Bash deny rule such as `Bash(git push *)` to `permissions.deny` in your settings. That rule applies to the main conversation and to subagents, and it matches the command text Claude writes.